# Design note: directory layout for browser toolset uploads and downloads

**Scope.** This note covers a driver for the Anthropic Python SDK's browser toolset (`browser_toolset_20260801`, used through `client.beta.messages`) with `file_upload` enabled. A file policy decides which files may be uploaded and which download paths the model may see.

```py
from anthropic.tools.browser import BetaLocalFilePolicy

file_policy = BetaLocalFilePolicy(
    upload_roots=["/task/uploads"],
    download_dir="/task/downloads",
)
```

**Decision 1: the model has no write path into `/task/uploads`.** The policy checks a path a single time, before the driver opens the file. There is no second check at the moment of opening, so nothing the model can reach may write to an upload root.

**Decision 2: downloads get one dedicated directory.** The driver is pointed at `/task/downloads`, which lies outside every upload root. A directory such as `/task/uploads/downloads` is ruled out because it sits inside a root. The model's other tools get no access to the download directory either. Downloaded files come from pages, so they are untrusted and are never executed, stored as trusted or forwarded unchecked.

**Decision 3: the driver sets the save location.** Passing `download_dir` does not move any download. The parameter only bounds the paths that the model may see, and it has that effect only with `expose_download_paths=True`. The configuration above does not set that flag. The driver's own download setting and `download_dir` name the same directory, so the bound matches reality if paths are exposed later.

**Decision 4: the shipped policy is used until it no longer fits.** Should the upload rules outgrow `BetaLocalFilePolicy`, the replacement implements `BetaFilePolicy` and builds on `beta_check_upload_path(path, roots)` instead of writing the path check from nothing. Changing the policy means building a new toolset and a new runner, as with any toolset option.